# Timeline: Claude Code 2.1.217 to 2.1.220

This timeline follows selected user-facing changes in four consecutive releases of Claude Code, Anthropic's agentic coding tool.

**2.1.217.** The prompt input gained emoji shortcode autocomplete. Typing `:heart:` inserts ❤️, a partial code such as `:hea` brings up suggestions, and the `emojiCompletionEnabled` setting disables the feature. Claude Code also stopped losing transcripts silently: it began warning when transcript writes fail (a full disk is one example) and when an inherited environment variable has turned session saving off. The login-expiry warning moved to 3 days before expiry, down from 5.

**2.1.218.** `/code-review` began running as a background subagent. Review work no longer filled the conversation, and the command kept stacked slash commands as its review target. `/deep-research` became manual only, meaning that Claude no longer launched it on its own. In `--ax-screen-reader` mode, word and line deletions made with `Option+Delete`, `Ctrl+W`, `Cmd+Backspace`, `Ctrl+U` or `Ctrl+K` began to be announced along with the deleted text.

**2.1.219.** Claude Opus 5 (`claude-opus-5`) arrived and became the default Opus model at that release. It came with 1M context and fast mode at $10/$50 per Mtok (million tokens). Opus 4.7 was removed from fast mode, which left `/fast` applying to Opus 5 and Opus 4.8. The claude-api skill was updated to default to Claude Opus 5, with a migration path from Opus 4.8.

**2.1.220.** The changelog entry for this release reads only "Bug fixes and reliability improvements".